**Can Claude tell whether a Drive folder is shared with outsiders before it writes there? And does it ask first before looking?**

In Claude Desktop on 3P 20.24353.0 or later it can, provided `managedMcpServers`, the key listing your organization's deployed connectors, includes a Google Drive or Gmail server. Before writing to a Google Drive file or folder, or before sending an email, Claude can check whether people outside your organization can read the item or would receive the message.

The check runs without asking the user. Claude Desktop reads the item's sharing list in Google Drive and can list as many as ten of the user's own files. It relies only on Google Drive tools that Claude is already able to use without asking.